Word counts convert to Claude tokens at more than one rate. A 200k-token context is roughly 150k words. A million tokens is about 750k words on older Claude models but only about 555k words on a model such as Claude Opus 5, so the same text takes up more tokens there. The cause of the difference is the current tokenizer, which Anthropic introduced with Claude Opus 4.7.